Before deleting her temporary copies, Ingrid wants a dependable way to tell whether a bundle of Artifact files arrived whole. She looks after build scripts at a museum's digital team and has been eyeballing file sizes.

The ZIP archive returned by the Compliance API's version download, `GET /v1/compliance/apps/code/artifacts/{artifact_id}/versions/{version_id}` with `multi_file_format=zip`, has a fixed layout she can test. It holds one top-level folder, named for the Artifact and version. Inside are an index called `files.json` and, under `files/`, the version's files that the archive includes.

The index is written last, which makes it a marker that the archive reached its end. Ingrid's script should treat an archive as incomplete if it cannot be opened or if its top-level folder has no `files.json`. An archive that passes this test can still leave out some files, which the index reports under `omitted_files`.